`/status [audience]`, `/client-letter [type]` and `/client-comms-log [case]` handle case communication in Anthropic's Claude for Law School Clinics plugin. The first writes a case status summary that is client-facing, internal or court-ready, and it files nothing. The second covers routine correspondence such as appointment confirmations, document requests and brief updates, but not substantive advice, which belongs to `/status client` or a conversation. The third keeps an append-only, per-case log of calls, emails, letters and in-person contacts, and stores no substantive legal analysis.